**Q: I keep seeing a folder called `capabilities` in Anthropic's cookbook repo. What's it for?**

The `capabilities` directory of the GitHub repository anthropics/claude-cookbooks holds the Capabilities section of the Claude Cookbooks. Its README describes it as a collection of guides that showcase specific capabilities where Claude excels. Each guide takes one capability and explores it in depth along three lines: potential use cases, prompt engineering techniques to optimize results, and approaches for evaluating Claude's performance. A guide on summarization or classification, for example, therefore deals with how to measure the output as well as how to prompt for it. The Claude Cookbooks as a whole provide code and guides designed to help developers build with Claude.